**Q: Where can I see which phones and browsers are approved for my Claude Code Remote Control sessions, and can I remove one myself?**

Yes, members manage their own devices. If Trusted Devices is on (the setting that requires an enrolled device to view or steer Remote Control sessions, available on Pro, Max, Ultra, Team, and Enterprise plans and off by default), open claude.ai/settings/account and find the **Trusted devices** section. It lists enrolled devices with their name, platform, and enrollment date. Removing a device revokes its credential immediately, and that device can re-enroll later. One gap to know about: a browser that enrolled in the background through a device-bound sign-in might not be listed there. Log such a browser out from the **Where you're logged in** list instead.